An idea for changing Model Context Protocol (MCP) transports passes through three stages before Core Maintainers see it as an SEP, the form in which a solution is presented to them. A contributor writes a core problem statement in `modelcontextprotocol/transports-wg`, then works with other interested participants on a solution, then revises that solution in response to feedback from the group. Presenting the SEP after group consensus is the fourth stage. Together these stages make up the problem-first workflow of the MCP Transports Working Group.